A brand-naming app has a slider that runs from "safe" to "wild." Behind it, the code maps the slider position to randomness settings sent with each Messages API call. The developer is about to move the app to Claude Fable 5.2.

Those settings are the sampling parameters `temperature`, `top_p`, and `top_k`, and requests to `claude-fable-5-2` or `claude-mythos-5-2` should omit all three. Certain values of these parameters return a 400 error, and a slider that sends many different values is exposed to that failure. The rule isn't new with the 5.2 models: Claude Fable 5.1 requests leave them out as well.

So the migration step is a deletion. The developer strips `temperature`, `top_p`, and `top_k` from the request builder, including any shared defaults that add them to every call, before changing the model ID.